# Handover note: the nightly admin-sync job and its API key

You are taking over a job that copies members and roles from our identity provider into our Claude Console organization through the Claude Admin API. Here is what to know about its credential.

**Why it uses a key.** The job manages admins, which means inviting an admin, giving a member the admin role, or changing or removing an admin. An access token from a federation rule can't do that, even with the `org:admin` scope. An API key can, but only while **Allow API keys to perform sensitive actions** is on. We use a service account key, so the linked service account has to be an admin as well. A personal key has the same requirement for its linked account.

**What that costs us.** The setting gives a leaked key the power to perform sensitive actions, the requests that change access, weaken protections, or move data. The damage can survive the key. A person holding a leaked Console Admin API key could invite themselves as an admin, and they would still be in the organization after we delete that key.

**Where the switch is.** Open https://platform.claude.com/settings/security. If you inherit another organization, check it there too, because Anthropic enabled the setting for some organizations to avoid breaking their existing scripts. Turn it off once nothing needs it.

**How to see changes.** In the Compliance API's Activity Feed, look in `claude_organization_settings_updated` for an `api_key_sensitive_actions_enabled` update.

**One hazard in the job itself.** Because its credential can manage admins, a sync can remove our admins or strip their role. Review how it treats them before you edit it.